**If I don't set a filter on `read_page`, that's the same as `"all"`, isn't it?**

They differ. The `filter` input of `read_page`, the accessibility-tree tool in the Claude Messages API's browser toolset, has the type `BrowserReadPageFilter` and accepts two values, `"all"` and `"interactive"`. Omitting it is a third case with its own behavior.

With no filter, every visible element is included. With `"interactive"`, only interactive elements are included. With `"all"`, off-viewport elements are included in addition. To read elements that lie outside the viewport, ask for them explicitly:

```json
{ "filter": "all" }
```